`thinking.type` selects the thinking mode of a Claude API request. Its value `"adaptive"` lets Claude think when the request calls for it, and its value `"enabled"` asks for extended thinking with a fixed `budget_tokens` amount. Claude Opus 5.6 and the other Claude 4.7 and later models answer `"enabled"` with a 400 error. Migrating to adaptive thinking on these models therefore goes in one direction only, and a rollback to the old budget does not exist there.